**Small noise, smaller ambitions**

*Plenty of room left above our Claude API eval's baseline, so noise can't be a blocker, right?*

It still can. `/claude-api hillclimb` compares the noise floor, meaning the paired-difference confidence-interval half-width on your target metric, against two quantities. One is headroom: ceiling minus baseline. The other is the smallest improvement you would act on. The noise floor has to stay within both.

Suppose headroom is 30 points, you would act on a 3-point gain, and the noise floor is 5 points. Headroom is ample, yet the eval fails the second comparison. The reverse also fails: a 5-point floor against only 4 points of headroom. When the floor is bigger than either number, the loop cannot show a real in-scope win, however good the changes are.